**Guarding a JSON parser in an invoice pipeline**

An accounting tool extracts totals from invoices and passes the model's output straight to a JSON parser. It uses structured outputs, the Claude API feature that has responses follow a supplied schema. The developer never added a failure branch and is now moving from Claude Sonnet 5.5 to Claude Sonnet 5.6.

In rare cases a response doesn't match the schema. On Claude Sonnet 5.6, such a response can have the stop reason `schema_enforcement_failed`, a value that Claude Sonnet 5.5 doesn't return. On Amazon Bedrock, an error is returned instead of that stop reason. This applies to both structured outputs and strict tool use.

The developer adds a step ahead of the parser that reads the stop reason and handles `schema_enforcement_failed` as a failure. The same check goes in front of any strict tool call, so that a mismatched call isn't run.